**Q: What should come out when the agent builds Canopy's frontend, and does it need a special server to run?**

It needs no special server. The Canopy build plan, in Anthropic's archived anthropics/riv2025-long-horizon-coding-agent-demo repository, requires the output to work when served from any static host. The build command is:

```bash
npm run build
```

This must produce clean static output in dist/, made up of index.html as the single entry point and an assets/ folder of JS/CSS bundles. All assets carry content hashes in order to bust caches when files change.

The plan attaches further conditions. The output must be compatible with single-page application (SPA) routing, handle the browser's back and forward buttons correctly, and have no CORS (cross-origin request) issues or external dependencies at runtime.